**Q: I @-mentioned a 40-page PDF in Claude Code expecting the whole text to land in context, and it didn't. Bug?**

A: That is intended behavior dating from Claude Code 2.1.30, released on February 3, 2026. From that version, PDFs longer than 10 pages returned a lightweight reference when mentioned with `@`, instead of being inlined into context. The same release added a `pages` parameter to the Read tool, so that specific page ranges of a PDF could be read. A range looks like this:

```
pages: "1-5"
```

With your 40-page file, the mention gives Claude a reference, and the Read tool's `pages` parameter reads the range you care about.